A staff engineer who maintains a shared repository keeps finding small helper scripts left behind after long AI-assisted coding work: one checks results, another hunts bugs, a third chains steps together. Nobody owns them, and he wonders whether other companies have hit the same mess.

Datadog did, according to the description of its Code with Claude session in San Francisco. As AI coding sessions at Datadog grew more ambitious, they produced reusable tools for three kinds of work: verification, debugging and orchestration. The description says those tools "sprawled into unmaintainable one-offs."

The context was heavy use. Per the same description, 90% of Datadog engineers had adopted AI coding tools for production work in the four months before the talk, with Claude Code driving two-thirds of that usage. The recorded session, given by Sesh Nalla, VP of Engineering, covers Temper, the constrained framework Datadog built in response.